`/explore-data`, the dataset profiling skill in the data plugin of anthropics/knowledge-work-plugins, covers the case where Claude has neither a data warehouse connection nor a file. It tells Claude to ask the user either to provide a table name, with their warehouse connected, or to upload a file. If the user describes a table schema, the skill directs Claude to give guidance on what profiling queries to run.